**My plugin repo has no manifest file at all. Can I still list it in a Claude Code marketplace, or do I need to turn off strict?**

You can list it, and `strict` makes no difference here. When the plugin that Claude Code fetches has no `.claude-plugin/plugin.json`, its entry in the `plugins` array of `marketplace.json` serves as the plugin's manifest, whether `strict` is `true` or `false`. Fields you write on the entry, such as `mcpServers`, `lspServers`, `userConfig`, and `channels`, then apply to the plugin. The `strict` setting only comes into play once the fetched plugin ships a `plugin.json` of its own and the entry also declares component fields such as `commands` or `agents`.